`GET /api/v1/monitor` lists all Datadog monitors, according to the datadog-api skill in Anthropic's claude-tag-plugins repository. Its parameters are `monitor_tags`, `tags`, `name`, `with_downtimes`, `page`, `page_size` and `group_states`, which accepts `all`, `alert`, `warn` or `no data`. `GET /api/v1/monitor/{id}` fetches one monitor and also takes `group_states`. For faceted search, `GET /api/v1/monitor/search` takes a `query` such as `status:alert team:foo` and returns `monitors[]` plus `metadata`. `GET /api/v1/monitor/groups/search` does the same search per alert group.